**Whole-task seconds or the first call?**

Picture an agent on the Claude API that makes five model calls to complete one eval task. If the latency work targets time to finish, the number that matters is the seconds taken by the entire task. If it targets a first-token metric, only the first of the five calls supplies the number. In a latency-focused eval hill-climb, that figure is written to the task's result row under `latency_s`.